**Multiple protocol versions in MCP clients and servers**

Model Context Protocol (MCP) clients and servers MAY support multiple protocol versions simultaneously. The keyword MAY makes this a permission, so an implementation is allowed to handle several versions but is not obliged to. In MCP version `2026-07-28`, each request declares the version it uses through the `io.modelcontextprotocol/protocolVersion` key in `_meta`, and the server accepts or rejects every request independently.